Entity disambiguation is the core question that the data-context-extractor skill, in Anthropic's Data Analyst plugin, labels "Critical". Claude is told to ask: "When people here say 'user' or 'customer', what exactly do they mean? Are there different types?" In the answer it listens for multiple entity types (user vs account vs organization), the relationships between them (1:1, 1:many, many:many), and which ID fields link them together.